**I thought any maintainer could put forward a change to MCP's governance structure. Is that wrong?**

Yes, under SEP-2085 (created 2025-12-05) that is wrong. Only Lead Maintainers may propose amendments to the Model Context Protocol governance structure. Proposing is not enough to make a change, though: an amendment takes effect only after a two-thirds (2/3) majority of all Core Maintainers approves it. The threshold is stated in terms of all Core Maintainers. The two roles are split, with Lead Maintainers proposing and Core Maintainers deciding. SEP-2085 has Final status and is kept as a historical record of the accepted design, so later changes are not reflected there.